A customer complains that one request to a booking agent took ages. The on-call engineer has a pile of tool calls and API requests and has been matching them to user messages by timestamp. With OpenTelemetry export enabled, the Claude Agent SDK gives her a direct link instead. Every tool call and every API request emits an event tagged with a `prompt.id`, which correlates all activity back to the prompt that started it. Looking up the slow request's `prompt.id` shows the work it triggered.

The events appear only when telemetry is on, which means setting `CLAUDE_CODE_ENABLE_TELEMETRY=1`, the `otlp` metrics and logs exporters, the protocol, and `OTEL_EXPORTER_OTLP_ENDPOINT`. The export can be pointed at an existing Grafana, Datadog, Honeycomb or Langfuse stack, so she can search in the tool her team already uses.